Add-on artifacts in the Anthropic Java SDK are packages released separately from the core `anthropic-java` library. They carry the cloud platform integrations and the client-side MCP helpers. An add-on goes into the build next to `anthropic-java`, the artifact that supplies the `AnthropicOkHttpClient` class used to create a Claude API client. The add-on and `anthropic-java` must be declared at the same version, for example 3.27.0 for each.